**Customizing the spinner words and removing the graduation cap icon**

The graduation cap icon in the Claude Code VS Code extension stands for the onboarding checklist. It is shown by default, and enabling `claudeCode.hideOnboarding` hides it.

The rotating verbs beside the spinner during a turn are configurable too. They come from an object with two fields, `mode` and `verbs`, matching those of the Claude Code CLI's `spinnerVerbs`. Left unchanged, the object looks like this:

```json
{"mode": "append", "verbs": []}
```

In VS Code's settings, that object is the value of `claudeCode.spinnerVerbs`.